**Q: I'm assuming one general "meetings" scope covers everything in the Zoom Meetings API, so I can request it once and call any endpoint. Is that right?**

No. The Meetings reference in the partner-built Zoom plugin, part of Anthropic's anthropics/knowledge-work-plugins repository, notes that Zoom API scope names are defined per operation and frequently use granular scope names. Its advice is to check the Zoom API Hub operation page for the exact scopes before implementation. The plugin's endpoint tables give the method, path, summary and operation ID, so a practical approach is to find the operation there, for example `recordingGet` for `GET /meetings/{meetingId}/recordings`, and then open that operation's page on the Zoom API Hub to confirm which scopes it requires.